**Q: A user profile has disappeared, and another one's Google-managed data controls look different. Which Claude compliance activity types should I filter on?**

Two types in the Claude Compliance API's feed match those cases. `platform_user_profile_deleted` records that a user profile was deleted. `platform_user_profile_google_managed_data_controls_updated` records that the Google-managed data controls of a user profile were updated. You can ask for both through the `activity_types[]` filter:

```http
GET /v1/compliance/activities?activity_types[]=platform_user_profile_deleted&activity_types[]=platform_user_profile_google_managed_data_controls_updated
```

Be careful with a similar-looking name. `platform_google_managed_project_data_controls_updated` concerns the Google-managed data controls of a Google Cloud project, not those of a user profile.